# Review of a setup plan: Sentry for Claude Tag

An administrator drafted this plan for giving Claude Tag access to Sentry errors and asked a colleague to review it.

> 1. Generate a user auth token from my Sentry account.
> 2. Set up the Sentry MCP server.
> 3. Save it, then decide which channels get it.
> 4. Place the token inside the sandbox.

**Item 1.** A user auth token ties Claude's access to you. Use a Sentry internal-integration token instead, so that the access belongs to no particular person.

**Item 2.** There is no MCP server to set up here. The Claude Tag Sentry connector talks to Sentry's HTTP API, and it is also separate from any member's personal claude.ai connector. To add it, go to **Organization settings > Claude Tag > Claude's connectors**, click **Add**, pick **Sentry**, fill in the connect form, and save with **Connect**.

**Item 3.** The order is backwards. Since this would be our first Sentry credential added from the **Claude's connectors** tab, it would be on in all workspaces and channels the instant you saved it. If we want narrower reach, that has to be sorted out before clicking **Connect**.

**Item 4.** Drop this step. The token goes into the connect form's **Claude's auth token** field. From there the Agent Proxy, the Claude Tag component that adds credentials at the network boundary, injects it outside the sandbox.